A harbor scheduling assistant recalculates berth assignments in a job that runs for minutes. Its developer wants dispatchers to keep asking questions meanwhile, and she is curious whether leaving a call open that long causes anything extra to be stored.

Async tools on the Messages API fit the job: her app answers the slow call with a `tool_result` block carrying `status: "running"` and sends the final result later. Without a message thread, the feature adds no storage of its own, and her application is what tracks the running calls. Async tools are eligible for zero data retention (ZDR), with restrictions for Covered Models.

Moving the conversation onto a message thread changes the picture. A thread isn't ZDR eligible, and its own retention then applies to the whole conversation, including calls that are still running. Async tools are not HIPAA eligible.